Some of the subleases posted to an artists' studio-sharing board never mention parking or furniture. The developer wants the summary to state plainly that the contract is silent, with no plausible-looking guess in the gap, and wants the text to start at the first bullet with no lead-in sentence.

Both needs are handled in the prompt sent to the Claude API. Anthropic's sublease summarization example for Claude Opus 5.6 includes this line after its format instructions:

```text
If any information is not explicitly stated in the document, note it as "Not specified". Do not preamble.
```

The first sentence gives Claude a fixed phrase to use for anything that the agreement leaves unstated. The second tells it to skip introductory text. The board's developer can place the line just ahead of the agreement text in the user message.